How does a veterinary clinic's assistant know that Claude's last response left something undone? Its developer runs slow lab-order lookups as async tools, calls that can return their results later, and the request also includes a server tool.

The check on the Claude Messages API compares IDs. For each `server_tool_use` or `mcp_tool_use` block in the response, look for a later block in that same response whose `tool_use_id` equals the call's `id`. When there is none, the call is unfinished, and the API runs it when the next request arrives.

The loop then branches on `stop_reason`:

* `pause_turn`: return the response with no `user` message after it.
* `tool_use`: answer the response's `tool_use` blocks in one `user` message.
* Any other value, such as `max_tokens`: leave the response out of `messages`.

Server tool and MCP connector calls can't be async themselves.